Every tuning round of a Claude-powered library-catalog search assistant has left behind a record of the edit that was made. This round made no edit: the score had stalled, so the time went into sorting the 20 remaining failures by root cause. The developer asks what to record and what comes next.

In the Claude API hill-climbing workflow (`/claude-api hillclimb`), a categorization round writes its bucket counts to `vN/change.md`, the round's change file, in place of a content diff. The user is told how many of the remaining failures are not artifact gaps (cases where the model lacked a needed fact) and what each cluster needs. Work is then dispatched per bucket instead of through one more content round aimed at everything. If 13 of her 20 failures trace to the grader and the harness, those get a grader fix and a harness fix.